Developers who expect to opt in to a beta before adding operator instructions midway through a Claude API conversation can skip that step. The gate is the model, which must support mid-conversation system messages (entries such as `{"role": "system", "content": "Terse mode enabled - keep responses under 40 words."}` in `messages`). Given a supporting model, the request goes out with no beta header through the ordinary Anthropic Python SDK call, `client.messages.create`.